A contract-review tool for a property management firm moves from Claude Opus 4.8 to Claude Opus 5.6 by changing only the model ID. Every request succeeds, yet the developer wonders whether the model is still working at the same level as before, because the code never specified one.

That level is the effort setting, and its default changed. Claude Opus 5.6 defaults to `medium`. Claude Opus 5, 4.8, 4.7, 4.6 and 4.5 and Claude Sonnet 5.5 and 5 default to `high`, so a Messages API request that omits effort now runs one level lower. Setting `output_config.effort` to `high` keeps the earlier level:

```json
{
  "model": "claude-opus-5-6",
  "max_tokens": 4096,
  "output_config": { "effort": "high" },
  "messages": [{ "role": "user", "content": "..." }]
}
```

The field is `outputConfig.effort` in the Java and PHP SDKs and `OutputConfig.Effort` in C# and Go. The developer can also test several levels before choosing one.